**Q: My Python agent goes through records one by one, each a self-contained job. What compaction threshold makes sense?**

Choose a low one, between 5k and 20k tokens. The Claude Cookbook published November 24, 2025 recommended that range for iterative tasks with clear boundaries and called it best for sequential entity processing. A low threshold makes the Anthropic Python SDK summarize and clear the history more often, so little context accumulates. The value goes in `compaction_control`, used with `tool_runner`:

```python
compaction_control={
    "enabled": True,
    "context_token_threshold": 20000,
}
```

Avoid going too low, since the summary itself could set off another compaction, and test a few values. This guidance covers SDK-based compaction; server-side compaction is recommended for Opus 4.6.